**One always-on model takes `"enabled"`; the rest don't**

A Claude API integration that needs extended thinking, requested through `"thinking.type.enabled"` with `budget_tokens`, has exactly one choice among models whose thinking is always on: Claude Mythos Preview. On disabling thinking, the model behaves like its always-on peers. It returns a 400 for `thinking: {"type": "disabled"}`, and the remedy is the same as for them, which is to leave the `thinking` field out. With no value specified, Claude Mythos Preview falls back to adaptive thinking.